Tomás, who tests a logistics firm's MCP server, passed the levels 50, 100 and 200 to a staged run, meaning calls per second, and added `--load-concurrency 100`. The MCP Inspector refused the command.

The flag he was missing is `--load-step-by`, which says what a stage's level sets. Its default, `concurrency`, makes each level the number of calls in flight, and for that reason `--load-concurrency` is refused. The other value, `rate`, makes each level the calls started per second over a fixed pool of `--load-concurrency` workers; in that mode `--load-rate` is the flag that gets refused. Since Tomás thinks in calls per second, he chooses `rate`:

```bash
mcp-inspector --cli <server> --method tools/call --tool-name search \
  --tool-arg query=mcp --load --load-steps 50,100,200 \
  --load-step-by rate --load-concurrency 100
```

The setting applies to levels from both `--load-steps` and `--load-ramp`.